**MCP Server Dev commands for widgets and packaging**

Besides its entry skill, the MCP Server Dev plugin for Claude has two commands for specific needs when building an MCP (Model Context Protocol) server. This one adds interactive widgets, such as contact pickers or confirmation dialogs, to a server:

```
/mcp-server-dev:build-mcp-app
```

This one packages a local server into a distributable MCPB bundle, an installable package that includes the server's runtime:

```
/mcp-server-dev:build-mcpb
```